**Model provider for local and SSH sessions in Claude Desktop**

Local sessions and SSH sessions in the Code tab of Claude Desktop (Claude Code in the desktop app) send conversations and code context to the model provider that the deployment configures. The default provider is Anthropic's API. Cloud sessions differ: they send that data to Anthropic's API for processing, including when they run in a self-hosted environment.